Couples using a wedding album designer often close the tab while a page layout is still being generated, and the app then discards the job. Days later they reopen the chat, ask about fonts, and find Claude holding out for a layout that no longer exists.

The layout was an async tool call on the Claude API, meaning a call that was answered with a `running` result while its work went on. The API never demands that such a call be ended, so the saved history is accepted as it stands. Its newest result for the call still says `running`, though, and Claude might wait for a result that will never come.

The fix belongs where the app abandons the job. If the finished layout can still be delivered, the app sends that real outcome. Otherwise it records a `failed` result for the call in `messages`.